A community MCP server offered at no charge can still cost money, and one that has gone stale becomes a fork that the integrator ends up owning. The cost appears when the server relies on a paid commercial driver, for example a vendor SDK or a JDBC licence. These two risks explain why Claude for Manufacturing's custom-connector skill, at Tier 2 of its seven-tier access ladder, asks for the server's dependencies as well as its licence, and for its publisher, its maintainer and the time of its last change.